**I've always put the Claude model ID in `model`. Our platform team named the Microsoft Foundry deployment `support-bot`, and now my Python code gets `Invalid model parameter`. What changed?**

On Claude in Microsoft Foundry, `model` takes the deployment name. That name matches the model ID by default, which is why the habit often works, but a custom name replaces it. With an `AnthropicFoundry` Python client stored in `client`:

```python
message = client.messages.create(
    model="support-bot",  # deployment name
    max_tokens=1024,
    messages=[{"role": "user", "content": "Hello!"}],
)
```

The C# and Go SDKs spell the field `Model`. Besides fixing the value, open the Foundry portal and confirm that the deployment exists and that it is configured correctly.